Indie game developers buy model access from a small company that forwards their calls to the Claude API through a gateway it operates. The company tracks each developer in its own billing table and believes that keeps their activity separate.

From Anthropic's side, the developers are not separate yet. Every request is tied to the organization that calls the API, so all of the developers' traffic arrives under the reseller's organization. One developer's usage can therefore get the entire reselling organization restricted or banned.

Claude Platform addresses this with user profiles. The reseller creates a user profile for each developer, its end customer, and receives an opaque ID from Anthropic. The gateway sends that ID on every request it makes for that developer, and the reseller checks that the requests carry it. A restriction or ban can then apply to one developer's profile.